# Four mistaken beliefs about failed Claude Tag API requests

These corrections apply to the Claude Tag API, a beta offered only to Claude Enterprise organizations. A Claude Tag Bundle has lists of repositories and plugins, along with credentials and domain entries.

**"A `503` means the Bundle is unchanged."** It may have changed. On plugins, the status means that Anthropic couldn't read the list or complete a check, and the change might have been stored. On repositories, GitHub failed or refused Claude's requests or Anthropic couldn't complete a check, and the API might have kept part or all of the change. Read the list again before deciding whether a retry is needed.

**"Splitting a large plugin request means sending separate batches."** Splitting is the right response when a request that added many plugins failed with `503`, but each request replaces the list. For a Bundle that holds A and B and needs C through F, send A, B, C, D and then A, B, C, D, E, F. Sending only E and F would replace everything before them.

**"Enough retries will get through."** Retries should use exponential backoff and have a limit, because some causes last. For a repositories request that keeps failing, stop and confirm that no GitHub organization in the Bundle blocks Claude's GitHub App, with an IP allowlist for instance. If that isn't the cause, and the Anthropic account team confirms that data storage outside the US isn't either, contact support.

**"Zero data retention makes the API read-only."** Under a restricted compliance configuration of that kind, `POST` requests are refused, yet `DELETE` requests are accepted. Such an organization can even remove a channel while Claude is on in it, which other organizations can't do.